Leila, a market researcher, switched to a different model in one of her conversations, and for weeks her new conversations in her company's Claude Enterprise workspace opened on that model. One morning they opened on another one, and she wondered whether her preference had been lost by mistake.

Nothing had broken. Her company uses an organization default model, the model that new conversations start on. With a default set, members can still switch models in their own conversations, and that choice carries to their next conversation. It lasts until the organization default is changed, which resets those selections.

An Owner at Leila's company had changed the default the evening before. To get her preferred model back, Leila switches to it again in a conversation, and it carries forward until the next change to the organization default.